Requests sent through Claude Platform's Batch API are billed at half price. The 50% reduction applies to every token in the request, and tokens that come from prompt caching are discounted along with the rest. What the developer gives up is a prompt response: results may arrive at any time within 24 hours, so the calling application has to be able to wait that long.